# Two layers of a chat: metadata and messages in the Compliance API

Chat data reaches a Claude Enterprise organization through the Compliance API in two layers, each served by its own endpoint.

The first layer is the index. List chats, `GET https://api.anthropic.com/v1/compliance/apps/chats`, returns a `data` array in which every chat has an `id` of the form `claude_chat_...` and a `name`. Three timestamps describe its life: `created_at`, `updated_at` and `deleted_at`. Its context comes from `model`, `organization_uuid`, a nullable `project_id`, and a `user` object holding `id` and `email_address`. An `href` points to the chat on claude.ai, and `tags` is an object such as `{"cost_code": "CC-4410"}`. All of this is metadata.

The second layer is the conversation. Get chat messages takes one chat ID and returns the chat content, attached files and inline artifacts, which are structured documents that Claude generates inside a chat.

```bash
curl --fail-with-body -sS \
  "https://api.anthropic.com/v1/compliance/apps/chats/claude_chat_01H5CWunD7RpVJ5bHa8RCkja/messages" \
  -H "x-api-key: $ANTHROPIC_COMPLIANCE_ACCESS_KEY" \
  -H "anthropic-version: 2026-10-21"
```

A complete export thus makes a follow-up call for each ID it wants content for.

Chats in the unified Claude experience fit the same two layers. One that continues in a session in the cloud remains a single chat, and the work Claude does there is recorded in each message's `content`. A `tool_use` block names the tool (`name`) and carries its `input`. A `tool_result` block carries the output, and `tool_use_id` matches it to the call. The result block can also hold connector text kept in a file. A parser should allow for the documented exceptions that chat messages do not return.